An IT administrator plans to roll out central Claude Code configuration to engineers who work in Claude Desktop, some of them on Windows with WSL. The restrictions on Claude's shell commands are currently switched on only through Desktop, and she doesn't want her rollout to remove them.

Those restrictions are Bash sandboxing, and her central configuration is Claude Code's managed settings. Before adding managed settings, she should check when Claude Code applies the policy that Claude Desktop passes to it. Unless her highest-priority managed source sets `parentSettingsBehavior` to `"merge"`, Claude Code can drop that policy, which turns the sandbox off if only Desktop turned it on.

So she sets `parentSettingsBehavior` to `"merge"` in that highest-priority source. On Windows, creating a managed settings file also makes users lose WSL sessions until she allows them, so she includes that step.